An empty result from a Common Room query on a CRM date field can come from using `op: "in"` with a duration, which yields nothing there. The working approach is ISO dates combined with `between`, `after` or `before`. The upper bound needs care: `max` is set one day past the final day of the window, except when the window already excludes its end, in which case the `end` date itself is used. These rules belong to the roi-attribution skill of the partner-built Common Room plugin.